External key requests belong to the storage and encryption group of Admin API sensitive actions, which a Claude Console organization expects to receive with an `org:admin` access token by default. Two paths create or change a key, and two workspace paths set a workspace's key when the request includes `external_key_id`:

```
POST /v1/organizations/external_keys
POST /v1/organizations/external_keys/{external_key_id}
POST /v1/organizations/workspaces                  with external_key_id
POST /v1/organizations/workspaces/{workspace_id}   with external_key_id
```